**Q: I validated my plugin in the directory's developer portal, it passed, and then I pushed a tiny README typo fix. Surely I can carry on without rerunning anything?**

You need to validate again before you continue. A validation result applies to one commit, so any push to the branch after validating calls for a new run. Select **Validate** on the **Source** step at claude.ai/directory/manage to run the checks for Anthropic's directory on the plugin again.

The same loop applies when a finding blocks submission: fix the problem in the repository, push the fix, and select **Validate** once more. The plugin pre-submission checklist explains what each kind of finding means.